**Giving an existing Claude Agent SDK agent a new task (TypeScript)**

Suppose you have built the bug-fixing agent from the Claude Agent SDK quickstart and now want a README, type hints or docstrings for `utils.py`. No new agent is needed, because the task lives in one field. Edit the `prompt` value passed to `query` and run the script again with `npx tsx agent.ts`.

```typescript
import { query } from "@anthropic-ai/claude-agent-sdk";

for await (const message of query({
  prompt: "Create a README.md documenting the functions in utils.py",
  options: {
    allowedTools: ["Read", "Glob"],
    permissionMode: "acceptEdits"
  }
})) {
  console.log(message);
}
```

For the other two jobs, swap in "Add type hints to all functions in utils.py" or "Add docstrings to all functions in utils.py".